A team lead starts a shared notes file for debugging tips and asks everyone to keep it current. He wants to know whether the habit will last, and what to do if it doesn't.

Twilio's Michael Carpenter tried this while building the Feature Factory with Claude Code. He kept a simple learnings file where he wrote down API quirks and debugging insights, and he says it failed within four sessions.

His replacement was what he calls a "documentation flywheel." Hooks write suggestions to a file that Claude can read, and the suggestions clear automatically when the docs are actually updated. Carpenter offers the reasoning as his own theory: "the system capturing knowledge has to be lower-friction than the discipline it replaces."